**Q: There's a string called `nextCursor` in the tool list I got back from an MCP server. Is it a page number I should parse and increment?**

It isn't a page number, and you shouldn't try to interpret it. In the Model Context Protocol (MCP) 2026-07-28 schema, `nextCursor` is an optional string on `ListToolsResult`, the result a server returns for `tools/list`. It is an opaque token, meaning its contents aren't meant for the client to decode, and it represents the pagination position after the last returned result.

If `nextCursor` is present, there may be more results available. Note the "may": the token doesn't guarantee that further tools exist. Because the field is optional, your client must also handle a `tools/list` result that has no `nextCursor` at all.